**Q: Am I right that the validated scales named in Anthropic's clinical-trial-protocol skill are examples, not a mandatory battery?**

Yes. The skill, part of the anthropics/life-sciences repository, lists common validated instruments as examples and says to use those appropriate for the indication. For quality of life, it names EQ-5D-5L, EORTC QLQ-C30 and SF-36. Functional assessments include Karnofsky, ECOG and the Barthel Index, and cognitive assessments include MMSE and MoCA. Imaging criteria depend on the disease: RECIST v1.1 for solid tumors and Lugano for lymphoma. For symptoms, the skill points to disease-specific scales without naming any. These examples support Section 8.1 of the protocol, Efficacy Assessments.